**CreateCredential and ListCredentials: endpoints**

CreateCredential and ListCredentials operate on the collection of secrets in one vault. In Claude Managed Agents (beta), a vault stores credentials that Anthropic manages for the developer, and each credential is an individual secret. The first operation creates a credential, and the second lists the credentials in that vault:

```
POST /v1/vaults/{vault_id}/credentials    CreateCredential
GET  /v1/vaults/{vault_id}/credentials    ListCredentials
```